An operations manager at a furniture wholesaler runs the links between her company's business applications on the Celigo platform. In one week she has to deal with a field mapping, a trading partner's EDI setup and a question about who can access what, and she wants AI help that covers all of it.

The Celigo plugin, listed in the Claude marketplace, is made for building integrations on the Celigo platform with AI. It has 30 skills, which cover flows, syncs, connections, exports/imports, mappings, scripts, settings forms, B2B/EDI, AI agents, APIs, topics, file storage, integrations, templates, access control, and troubleshooting. Her three tasks fall under mappings, B2B/EDI and access control. The plugin's marketplace listing has an "Add to Claude" link for adding it.